**I saw a webinar called "Inside Claude for Financial Advisors" on Anthropic's site. Is that a product demo, or more of a general talk about AI in finance?**

It is specific to one product. "Inside Claude for Financial Advisors" is an on-demand Anthropic webinar that gives a walkthrough of how Claude for Financial Advisors works and how an advisory firm can get started with it. Claude for Financial Advisors connects Claude to the tools a firm already runs on. The featured speakers all come from Anthropic: Belinda Neal, Managing Director for Financial Services; Peter Nolan, Head of Asset & Wealth Management; and Drew Parker, Financial Services Lead.